Ten OAuth scopes cover getting, listing, creating, updating and deleting Zoom tracking fields, two for each operation, and none of them lacks a suffix. The partner-built Zoom plugin for Claude records the `:admin` set, in that order, as:

```
tracking_field:read:tracking_field:admin
tracking_field:read:list_tracking_fields:admin
tracking_field:write:tracking_field:admin
tracking_field:update:tracking_field:admin
tracking_field:delete:tracking_field:admin
```

The other five end in `:master` instead. Together they form the Tracking Field table of the plugin's granular scopes reference in anthropics/knowledge-work-plugins.